CRIS is the label attached to regional endpoints for Claude on Amazon Bedrock (`bedrock-runtime`). A regional endpoint routes traffic through specific geographic regions, and this endpoint type is required for data residency and compliance requirements. It also costs more in a defined set of cases: on Claude 4.5 and later models outside AWS GovCloud, regional endpoints carry a 10 percent pricing premium over global endpoints.